Claude, like other large language models, is trained on content such as text, images and multimedia so that it learns the patterns and connections between words and content. Anthropic states that such models do not store text the way a database does, and that they do not simply "mash-up" or "collage" existing content. They identify general patterns in text to help people create new content. After training is complete, the models have no access to the original training data and do not pull from it.